**Q: My understanding is that the later steps of the initiating-coverage skill shouldn't run unless the earlier work actually exists. Correct?**

A: Correct. The initiating-coverage skill in anthropics/financial-services tells Claude to always verify prerequisites before starting any of its five equity research tasks. Tasks 3-5 depend on earlier tasks, and the rule for them reads: "Never execute Tasks 3-5 without verifying required inputs exist." Those three are valuation analysis (Task 3), chart generation (Task 4) and report assembly (Task 5). Valuation needs the financial model from Task 2, for example, and report assembly needs all of Tasks 1-4. If you ask for valuation, Claude is instructed to confirm that the model exists before it proceeds.